The inbox-manager skill in Anthropic's Small Business plugin, published in the GitHub repository anthropics/knowledge-work-plugins, produces an email digest for a business owner. Its digest format reference opens with the statement "The digest is the product" and treats everything else the skill does as upstream of it. The reference sets a reading target of ninety seconds, picturing an owner who is holding coffee. When a digest takes longer than that to read, the reference puts the fault on triage that was too loose, not on a format that was too tight.